Project usage at a sportswear brand appears to be shrinking, according to an internal chart, though designers say that they use projects more than ever. The Claude Enterprise organization has been adopting the newer kind of project, and the chart reads the long-standing usage endpoint.

That classic project usage endpoint reports classic projects only. On November 30, 2026, the Claude Enterprise Analytics API began reporting daily usage of the new projects experience, in beta for Claude Enterprise organizations, at a separate address:

```
GET /v1/organizations/analytics/projects
```

The chart needs both endpoints to show both kinds of project.

The Compliance API gained coverage of the new projects experience on the same day. Its project endpoints returned these projects with `is_coordinated` set to `true` and with IDs that start with `chan_`, which gives the developer two ways to recognize them in a project listing.